The harness design checks are one of four groups in `references/audit.md`, the Phase 1 audit checklist of the eval-audit-and-sweep skill from Anthropic's "Picking the Right Model" workshop at Code with Claude. They cover the harness, meaning the code that sets up, runs and records each eval trial around the model call. The central failure mode they watch for is conflation. It happens when a non-model artifact, such as an infra error, a truncated response, a broken tool or a retry delay, lands in the same column as a genuine model result. The eval then attributes to the model something that belongs to the plumbing.